**Console values and user approval**

The Enterprise Admin Console is where administrators edit the configuration of Claude Desktop on third-party (3P) in a browser, under **Organization settings** on claude.ai. A value set in the console needs no approval from the user. Users sign in to the app with their work accounts, and the app downloads the settings that apply to them.